**Retrospective: Why Our Label-Printing Skill Missed Its First Launch**

*What we built.* Our warehouse team wrote a custom Agent Skill, a `SKILL.md` file plus a script, that lays out shipping labels. We developed it in Claude Code and planned to serve it from our backend through the Claude API's Messages API.

*What went wrong.* The first instruction in the Skill told Claude to install a barcode library globally and then run the script. That step had two flaws. In Claude Code, global installation is discouraged, and a Skill should install packages only locally so that it doesn't interfere with the user's computer. On the Claude API the step could never succeed, because packages cannot be installed during execution and only pre-installed ones work.

*What we had misunderstood.* We pictured the script running on our own server next to its usual dependencies. With the Messages API, Skills run inside the code execution tool's container, which is the reason every request that uses Skills has to include that tool. The packages that matter are the ones already configured in that environment.

*What we changed.*

1. We compared each import in the script with the list of available packages in the code execution tool documentation.
2. For the Claude API version, we deleted the install step and rewrote the script to depend only on listed packages.
3. For the Claude Code version, we switched to a local install.
4. Our Skill proposal template now opens by asking which surface (claude.ai, the Claude API or Claude Code) will run the Skill. The surface sets the runtime environment, so network and package constraints are settled before anyone writes code.